**When the TypeScript client started noticing browsers**

Recognizing that code is running in a web browser became part of the Anthropic TypeScript SDK client's behavior on 2023-08-12, the date of version 0.6.0. Anyone tracing the SDK's browser history will find two milestones: 0.6.0 made the client detect browser usage, and 0.27.0, dated 2024-08-21, was the release that added support for browser usage.